A moving company's quoting agent, built on the Claude API, writes lengthy notes as it works through a customer's inventory, access details and dates. To speed it up, the developer imposes a tight format on the quote and tells Claude to stop commenting between tool calls.

Both are recognized levers for long visible output, alongside structured outputs, and they carry two risks. First, an output shape can cut content the task needs: a format with no room for remarks may lose the warning about a piano on the third floor. Second, in an agent, shorter replies change what happens next, so later steps may go differently from before. A timing says nothing about either risk. The developer runs the whole eval, with the current and shortened versions on the same tasks in one run, and keeps the change only if quality held and the wait fell.